Tracing an apply request by request, with each response alongside, takes one environment variable in the Anthropic Terraform provider (`anthropics/anthropic`). The logged API requests and responses hide the provider's credentials and schema-sensitive fields, though a secret may still appear in another field or an error message, which is why the log needs a read-through before anyone else sees it. The variable is `TF_LOG_PROVIDER`, set to `DEBUG`:

```bash
TF_LOG_PROVIDER=DEBUG terraform apply 2> provider.log
```